# Comparison: What Claude's contract, deal, document and e-discovery connectors do

Anthropic's article "Claude for the legal industry" groups its MCP connectors, which let Claude interact with systems legal teams already use, by function. The table compares four groups, including the access condition stated for each connector.

| Group | Connector | What Claude can do | Stated access condition |
|---|---|---|---|
| Contract lifecycle and drafting | Definely | Resolve definitions, validate cross-references, map dependencies and run structural diffs through live, deterministic access | None stated |
| | Docusign | Surface renewal dates and obligations; orchestrate workflows from drafting through signature and post-signature management | None stated |
| | Ironclad | Answer plain-language questions over the repository and workflows | Scoped automatically to each user's permissions |
| Deal rooms and transaction documents | Box | Search, access and query files; create or update content; extract metadata fields | Existing Box security and access policies enforced |
| | Datasite | Set up folders, invite users, search, track buyer Q&A and audit data room readiness | None stated |
| Document management | iManage | Reach matter history, documents and institutional knowledge without bulk exports or custom integrations | Permission-bound and auditable |
| | NetDocuments | Search, retrieve and draft from precedents | Organization's permissions and governance policies respected |
| E-discovery and review | Consilio | Use a client's own live matters and Aurora Legal AI | Scoped to what the user is already entitled to see |
| | Everlaw | Search, organize and retrieve project documents by metadata, keywords and document types, with direct review links | None stated |
| | Relativity | Stand up matters, shape workspace schema, govern access and analyze usage in RelativityOne | None stated |

"None stated" means only that the article's description of that connector mentions no condition.